**Q: Canopy monorepo: where do the AWS resources, browser tests and root config go?**

According to the Canopy build plan in Anthropic's archived `riv2025-long-horizon-coding-agent-demo` repository, the AWS resources are defined in `infrastructure/lib/canopy-stack.ts`, which covers API Gateway, Lambda, DynamoDB and S3/CloudFront. The entry point of the AWS CDK app is `bin/canopy.ts` in the same `infrastructure/` workspace.

End-to-end tests sit in `e2e/`, which holds a `playwright.config.ts` and two Playwright test files under `tests/`: `api.spec.ts` and `app.spec.ts`. At the root of `generated-app/`, the plan places `tsconfig.base.json`, a shared TypeScript config that is strict and targets ES2022, together with `claude-progress.txt` and `tests.json`.